The code execution tool on the Claude Platform provides a sandbox in which agents run code during a conversation to filter context, analyze data or perform calculations. The memory tool stores and retrieves information across conversations through a persistent file directory, so agents can retain context without keeping everything in the context window. Anthropic made both generally available on February 17, 2026.